A junior developer keeps switching to the browser to see whether her pull request has been reviewed. She would prefer to see its state in the terminal where she already works.

Claude Code 2.1.20 added a PR review status indicator to the prompt footer. It shows the state of the current branch's PR as a colored dot with a clickable link. Four states are covered: approved, changes requested, pending and draft. A glance at the footer tells her where the review stands, and the link is there to click when she wants more.

Version 2.1.23 extended the display to finished work. It changed merged pull requests to show a purple status indicator in the prompt footer, so on 2.1.23 purple means that her pull request has been merged.